**The Ironclad connector in a vendor risk review**

Ironclad is an optional connector for a vendor risk review in Claude Cowork. It is relevant when a company's executed contracts live in Ironclad. Once it is connected, Claude can match the vendor's MSA (master services agreement) and DPA (data processing agreement) to the signed record. A team that keeps executed contracts elsewhere can leave this connector out of the setup.